**Q: I believe Claude Code's protection against stalled response streams is opt-in, so I'd have to switch it on for my provider. True?**

Not since Claude Code 2.1.196, which turned the streaming idle watchdog on by default for all providers. The watchdog monitors the response stream, and when the stream produces no events for 5 minutes, it aborts and retries. No action is needed to get it. The step you would have to take is the opposite one, disabling it, which you do with this setting:

```bash
CLAUDE_ENABLE_STREAM_WATCHDOG=0
```